**How can I see how long a Managed Agents thread actually worked versus how long it existed?**

Read `stats` on the session thread object in the Claude API's beta Managed Agents sessions. It offers three optional numbers, all in seconds:

- `active_seconds`: cumulative time spent actively running, with idle time excluded
- `duration_seconds`: time elapsed since the thread was created; for archived threads it is frozen at the final update
- `startup_seconds`: time the thread took to begin running; zero for child threads, which start immediately

Compare `active_seconds` with `duration_seconds` to answer your question. The whole `stats` object is null until the thread's first status transition, so handle that case. The Archive Session Thread endpoint includes `stats` in its response.